# Worked example: extracting a contact with the Claude Go SDK

A Go service receives sales emails and needs a name, a plan and a demo flag from each. It uses structured outputs, the Claude API feature that makes the response follow a JSON schema, with Claude Opus 5.6.

In Go, a raw schema is an ordinary `map[string]any`. The map is the `Schema` field of `anthropic.JSONOutputFormatParam`, which is the `Format` field of `anthropic.OutputConfigParam`, which is the `OutputConfig` field of `anthropic.MessageNewParams`. Those params are sent with `client.Messages.New`.

```go
type ContactInfo struct {
	Name          string `json:"name"`
	PlanInterest  string `json:"plan_interest"`
	DemoRequested bool   `json:"demo_requested"`
}

func main() {
	client := anthropic.NewClient()

	message, _ := client.Messages.New(context.TODO(), anthropic.MessageNewParams{
		Model:     anthropic.ModelClaudeOpus5_6,
		MaxTokens: 1024,
		Messages: []anthropic.MessageParam{
			anthropic.NewUserMessage(anthropic.NewTextBlock(
				"Extract the key information: John Smith is interested in " +
					"our Enterprise plan and wants to schedule a demo.",
			)),
		},
		OutputConfig: anthropic.OutputConfigParam{
			Format: anthropic.JSONOutputFormatParam{
				Schema: map[string]any{
					"type": "object",
					"properties": map[string]any{
						"name":           map[string]string{"type": "string"},
						"plan_interest":  map[string]string{"type": "string"},
						"demo_requested": map[string]string{"type": "boolean"},
					},
					"required":             []string{"name", "plan_interest", "demo_requested"},
					"additionalProperties": false,
				},
			},
		},
	})

	for _, block := range message.Content {
		switch variant := block.AsAny().(type) {
		case anthropic.TextBlock:
			var contact ContactInfo
			json.Unmarshal([]byte(variant.Text), &contact)
			fmt.Printf("%#v\n", contact)
		}
	}
}
```

The loop at the end recovers the result. It walks `message.Content`, uses a type switch on `block.AsAny()` to pick out the `anthropic.TextBlock`, and decodes `variant.Text` with `json.Unmarshal`. The struct's `json` tags repeat the schema's property names, so `plan_interest` lands in `PlanInterest` and `demo_requested` lands in `DemoRequested`.

This schema was written by hand with `additionalProperties` set to `false` and no unsupported features, which the API would reject with a 400 error. If the service should have the Go SDK transform a map schema, it passes the map through `BetaJSONSchemaOutputFormat()`. That function belongs to the beta API, not to the call shown above.